A research coordinator would like to ask Claude, from a chat window, to show all the past conversations with her lab's agents. Her developer looks for a tool that lists them and finds none.

The TypeScript MCP server for Claude Managed Agents (anthropics/claude-quickstarts, `managed-agents/mcp-server-typescript`) does not expose `sessions.list`. A session is one running conversation with a managed agent, and that endpoint would enumerate every session in the workspace. The quickstart advises adding it only with the allowlist filter that `listAgents` uses. That allowlist is `ALLOWED_AGENT_IDS`, the setting that narrows the server to named agents; with it set, the `list_agents` tool fetches exactly those agents and nothing else. A session listing added by the developer should carry the same filter.